**Q: I ran `claude setup-token` and approved it in the browser. Which file did Claude Code store the token in?**

None, because the command doesn't save the token anywhere. `claude setup-token` takes you through the same browser authorization flow that `/login` uses, and after you approve access it prints the one-year OAuth token in your terminal. From there the job is yours: copy the token and assign it to the `CLAUDE_CODE_OAUTH_TOKEN` environment variable in each place where Claude Code should authenticate, such as a CI job. On macOS, Linux or WSL that looks like this:

```bash
export CLAUDE_CODE_OAUTH_TOKEN=your-token
```